The Batch API discount and prompt caching discounts stack on the Claude API. The Batch API serves tasks that are not time-sensitive, and prompt caching reduces the cost of repeated context. Using the two features together yields significant savings compared with standard API calls. Claude Managed Agents sessions are an exception: they have no batch mode, so the Batch API discount does not apply to them, although the prompt caching multipliers do.